Say a support bot on Claude Sonnet 5.6 updates one tool's description on turn five, then resends the history with the thinking blocks from earlier turns. By default, the Messages API answers with a 400 error. An altered system prompt or a modified earlier message would have the same effect, because nothing that precedes a returned thinking block may change. The test involved is the prefix check, and its error is recognizable by the phrase "bound to a different conversation".